**Q: I'm new to this and want to hook my app up to Zoom Mail. I figured any Zoom account would be enough to get going. Is that right?**

No. According to the Zoom Mail reference in the Zoom plugin (a partner-built Claude plugin in the anthropics/knowledge-work-plugins repository), integrating with Zoom Mail requires a Zoom Workplace Pro or higher account, written "Pro+", that has Zoom Mail. The reference's prerequisites name the eligible plans as Zoom Workplace Pro, Standard Pro, Business or Enterprise. Zoom Mail must also be enabled: Pro accounts have it by default, while Business and Enterprise accounts must enable it. You will need an OAuth app with mail scopes as well.